**Exit code 2 from a Claude Code hook**

Exit code 2 is how a Claude Code hook, a custom shell command you register, blocks a tool call:

```bash
exit 2
```

A hook that exits with this code stops the call before permission rules are evaluated. As a result, a blocking hook takes precedence over allow rules, and the block applies even when an allow rule would otherwise let the call proceed.